A security analyst reviewing a planned support agent worries about three things happening while it runs: hostile instructions slipped into the text it reads, a tampered tool steering it wrong, and information escaping where it should not go. Model Armor is the component that the Anthropic and Google Cloud webinar "Claude on Google Cloud: Monitoring and Securing Agents at Scale" presents for these risks. According to the webinar, Model Armor is designed to detect and block prompt injection, tool poisoning, and data leakage. It is meant to do this at runtime, that is, while the agent is operating. The webinar describes this as what Model Armor is designed to do, and explaining how it works toward that is one of the listed learning topics of the on-demand technical session.